**Incident review (hypothetical): sign-ins fail after a signing key rotates**

*Summary.* A service that uses Sign in with Claude, a beta feature, verifies ID token signatures itself because no library selects the key for it. One day it began rejecting ID tokens with its own "no matching key" error, although nothing had been deployed.

*How the verifier worked.* An ID token's header names the algorithm in `alg` and the signing key in `kid`. At startup the service fetched the keys from the `jwks_uri` in the discovery document and kept them in memory. For each token it compared `alg` with the **ID token signing algorithm** on the app's **Settings** tab in the Claude Console and rejected any other value. It then picked the key whose `kid` and `alg` both matched the header and verified the signature with a cryptography library.

*Cause.* The signing keys rotate. The rejected tokens named a `kid` that was absent from the copy fetched at startup, and the service never fetched the keys a second time.

*Fix.* A lookup that finds no matching key now triggers a fresh fetch from `jwks_uri`. If the refreshed keys still contain no match for `kid` and `alg`, the service rejects the ID token.

*Other findings.*

- The `alg` check was correct for steady state, but it had no way to accept both ES256 and RS256 during an algorithm switch in the Console. That exception has been added.
- The handler treated a valid signature as the final test. It now goes on to check the ID token's claims after the signature passes.